**Q: Added a second repo partway through a self-hosted Claude Code session. The clone failed with a git auth error, but the first repo was fine. Why?**

The two repositories are cloned differently. In a Claude Code self-hosted environment (public beta, Team and Enterprise plans), repositories selected at session creation are cloned by the runner, the process you deploy in your network, or by your `checkout` lifecycle hook. A repository added mid-session is cloned by Claude itself, using `git clone` over HTTPS. If the runner wasn't started with `--use-anthropic-git-proxy` and nothing on the host can read that repository, the clone fails with a git authentication error.

The simplest prevention is to select every repository that the session needs when you create it. If a clone has already failed, configure git so that sessions have access to that repository.